# Message content in Claude API and Anthropic SDK spans

OpenTelemetry spans from the Claude API and the Anthropic SDK can record what was said in a request, but only in attributes tagged Content, and those exist only on spans with Full content. The rule is the same for both sources. Content that is too large is shortened to fit the content limits, and `anthropic.content.truncated` is set to `true`. When Anthropic's safeguards withhold content from a response, the API's spans leave it out as well.

The message attributes are JSON strings that follow the message format of the OpenTelemetry GenAI conventions. One Anthropic content block yields one message part, both on the Messages API and in Claude Managed Agents message events such as `agent.message`.

| Kind of block | Block types | Resulting part |
| --- | --- | --- |
| Text | `text` | `text` |
| Tool call | `tool_use`, `server_tool_use` | `tool_call` |
| MCP tool call | `mcp_tool_use` | `tool_call` with `anthropic_mcp_server_name` |
| Tool result | `tool_result`, `mcp_tool_result`, a server tool's result such as `web_search_tool_result` | `tool_call_response` |
| Thinking | `thinking` | `reasoning` |

Two rows need a qualification. A `tool_use` block that has a `toolset_name`, such as `computer`, also gets `anthropic_toolset_name` on its part. The `reasoning` part omits the `thinking` block's signature, and it never occurs in Managed Agents spans, since the `agent.thinking` event carries no thinking content.

Every other block is reduced to a marker. The part takes the block's `type` with `anthropic_` in front and has no other fields, so an `image` block is recorded as `anthropic_image`.